**Engagement, social set, and LinkedIn tool names on Claude's marketplace**

Four tools with "engagement" in their names are available in one social media scheduling integration for Claude: `create_engagement`, `list_engagements`, `get_engagement_parent`, and `engagements_detach_engagement`. Alongside them are two tools that refer to social sets, `list_social_sets` and `get_social_set_details`, as well as `get_me` and `linkedin_resolve_linkedin_organization_from_url`. These eight identifiers come from the tool list that Claude's marketplace shows for Typefully.